`/compact` in Claude Code drops the images and attachments that have accumulated in a conversation. That makes it the fix for a `Request too large` error, which means the raw request body passed the API's 32MB limit, provided the message does not contain `compacting cannot make it fit`. When that phrase does appear, press Esc twice to step back past the large content or run `/clear` instead.